# Decision Guide: Where to Add Your Own Logic to the Zoom Plugin's Linux Video SDK Bot

The Zoom plugin's Linux session-join example, in the anthropics/knowledge-work-plugins GitHub repository, handles Zoom Video SDK events in BotDelegate.cpp. That file includes "BotDelegate.h" and implements `BotDelegate`, a subclass of `IZoomVideoSDKDelegate`. Its callbacks span session, error, user, password, host/manager/name and raw audio events, and most log with `printf`. Several contain comments showing where more code belongs.

**If the bot needs a participant's video,** extend `onUserVideoStatusChanged(IZoomVideoSDKVideoHelper*, IVideoSDKVector<IZoomVideoSDKUser*>*)`. It logs every user whose video status changed, and the comment `// Subscribe to video here if needed` marks the spot.

**If the session has a password,** extend `onSessionNeedPassword` for the request and `onSessionPasswordWrong` for a wrong password. Both get an `IZoomVideoSDKPasswordHandler* handler` and, as shipped, only print the event. Uncomment `handler->inputSessionPassword(...)` to send or retry a password, or `handler->leaveSessionIgnorePassword()` to leave.

**If one combined audio stream is enough,** use `onMixedAudioRawDataReceived(AudioRawData*)`, which carries mixed audio from all participants. Its body holds only comments, and they show how to read an `AudioRawData` object:

```cpp
void BotDelegate::onMixedAudioRawDataReceived(AudioRawData* data_) {
    // Process mixed audio (all participants)
    // char* buffer = data_->GetBuffer();
    // unsigned int len = data_->GetBufferLen();
    // unsigned int sampleRate = data_->GetSampleRate();
}
```

`GetBuffer()` gives a `char*` buffer, while `GetBufferLen()` and `GetSampleRate()` give the length and the sample rate, each as an `unsigned int`.

**If the bot must know whose audio it has,** use `onOneWayAudioRawDataReceived(AudioRawData*, IZoomVideoSDKUser*)`. It delivers audio per user, and its second argument identifies that user.